# Comparing `package-reader` and `valuation-runner` in Valuation Reviewer

Two tiers of the Valuation Reviewer managed-agent template, from Anthropic's anthropics/financial-services repository, differ in what they are exposed to and what they can reach. The template treats valuation packages provided by a general partner (GP) as untrusted and isolates the work in three tiers; the third, `publisher`, is the Write-holder.

| | `package-reader` | `valuation-runner` / Orchestrator |
|---|---|---|
| Touches untrusted documents | Yes | No |
| Tools | `Read`, `Grep` only | `Read`, `Grep`, `Glob`, `Agent` |
| Connectors | None | portfolio (read-only) |

Both tiers have `Read` and `Grep`. The orchestrating tier adds `Glob` and `Agent`, and it has the portfolio connector, which is read-only. The tier that handles the untrusted GP documents has the shorter tool list and no connector at all, and its output takes a restricted form: JSON that is length-capped and schema-validated. Neither of the two has `Write` or `Edit`.

A team that wants to put these tiers into service deploys the whole template with one script. From the directory `managed-agent-cookbooks/valuation-reviewer`, the team exports `ANTHROPIC_API_KEY` and `PORTFOLIO_MCP_URL`, then passes the slug `valuation-reviewer` to the deploy script:

```bash
export ANTHROPIC_API_KEY=sk-ant-...
export PORTFOLIO_MCP_URL=...
../../scripts/deploy-managed-agent.sh valuation-reviewer
```